# Worked Example: Tracing Task 1 Research into Charts

Suppose an analyst is using the initiating-coverage skill from the equity-research plugin in Anthropic's anthropics/financial-services GitHub repository and wants to know what the Task 1 company research document must support when Task 4 (Chart Generation) starts.

**Step 1: Find the share that depends on Task 1.** Task 4 has four required inputs. The Task 1 research document accounts for 9 charts, the Task 2 financial model with all 6 tabs for 8, the Task 3 valuation tabs for 6, and external data access for 2. The research document therefore carries the largest share.

**Step 2: Match research topics to chart numbers.** The input checklist ties company history and milestones to charts 05 and 06, management team and org structure to 07, product portfolio to 08, customer segmentation to 09, total addressable market (TAM) sizing to 15, and the competitive landscape to 16, 17 and 18. That makes nine charts.

**Step 3: Place them in the report.** Seven of the nine fill the whole Company 101 section: chart_05 Company Overview/Timeline, chart_06 Key Milestones Timeline, chart_07 Organizational Structure, chart_08 Product Portfolio Overview, chart_09 Customer Segmentation, chart_15 Market Size Evolution (TAM) and chart_16 Competitive Positioning Matrix. The other two, chart_17 Market Share Breakdown and chart_18 Competitive Benchmarking, make up the Competitive & Market section.

**Step 4: Consider a gap.** If the competitive landscape has not been mapped, the check for charts 16, 17 and 18 fails, which touches one Company 101 chart and both Competitive & Market charts. The skill does not allow placeholder charts or skipped charts as a way around missing data.